**Q: After a model swap, even my token counting calls fail with a complaint about `tool_choice`. I'm only counting tokens. What's going on?**

Your request probably forces a tool call, and the new model doesn't support forced tool use. Such Claude models refuse both forcing forms, `tool_choice: {"type": "any"}` and `tool_choice: {"type": "tool", "name": "..."}`, and the token counting endpoint applies the same rule. The Claude API returns a 400 `invalid_request_error`:

```text
tool_choice: type "tool" and "any" are not supported for this model.
```

Two types remain valid on these models: `auto`, which is the default, and `none`. Update the counting request along with the request that generates the response, for example:

```json
"tool_choice": {"type": "auto"}
```